**`NotebookEditOutput` in the TypeScript Agent SDK**

`NotebookEditOutput` is returned by the `NotebookEdit` tool in the TypeScript Agent SDK. It gives the result of a notebook edit, with the file's contents before and after in `original_file` and `updated_file`. The optional fields are `old_source`, `old_cell_type`, `cell_id` and `error`. Only `old_cell_type` can be `"raw"`, while `cell_type` is limited to `"code"` or `"markdown"`.

```typescript
type NotebookEditOutput = {
  new_source: string;
  old_source?: string;
  old_cell_type?: "code" | "markdown" | "raw";
  cell_id?: string;
  cell_type: "code" | "markdown";
  language: string;
  edit_mode: string;
  error?: string;
  notebook_path: string;
  original_file: string;
  updated_file: string;
};
```